**Q: How is the "sub-transactions in scope" number calculated in the TRES rollup inventory?**

It is the `totalCount` of a `subTransaction` query. The tres-rollup-rules skill in the TRES Finance plugin for Claude Code gives it in this form, where the two timestamps bound the optional analysis window:

```graphql
query InScope($ts_Gte: DateTime, $ts_Lte: DateTime) {
  subTransaction(timestamp_Gte: $ts_Gte, timestamp_Lte: $ts_Lte) { totalCount }
}
```

When all history is being analyzed, the timestamp arguments are omitted entirely. The skill then has Claude sum up the inventory for the user with the number of wallets, the number of existing rollup rules and how many are active, and the sub-transaction total: "Found X wallets, Y existing rules (Z active), N sub-transactions in scope."